**Converting many files at once without conflicting edits**

Parallel edits across a large set of files can collide. Giving every file its own isolated copy prevents those conflicts, and Claude Code will work that way when you ask:

```text
use a workflow to migrate every component under src/components/ from JavaScript to TypeScript, working on each file in its own isolated copy
```

From this prompt Claude writes and runs a dynamic workflow, a script that directs many subagents. It finds the target files, transforms each in isolation, and verifies every result, which is the "migrate many files in parallel" pattern.